**Q: We're adding Claude API message threads to a Python service. What's the fallback when a thread can't be continued?**

Start a new thread by resending everything. With message threads (beta, flag `message-threads-2026-08-12`), catch `anthropic.NotFoundError` and `anthropic.BadRequestError`, and re-raise unless `error.details.error_code` is one of the three lost-thread codes. Below, `send` stands for your own function that makes the Messages request with the beta flag, and `fixed` holds the settings every request shares.

```python
LOST = ("thread_not_found", "thread_already_continued", "thread_continue_in_flight")
whole = fixed | {"system": system, "messages": history, "thread": {"type": "create"}}
try:
    m = send(request)
except (anthropic.NotFoundError, anthropic.BadRequestError) as e:
    details = e.body.get("error", {}).get("details") if isinstance(e.body, dict) else None
    if (details or {}).get("error_code") not in LOST:
        raise
    m = send(whole)
```

This recovery works only if your client keeps its own copy of the system prompt and the full message history, so keep appending each turn to `history`.